Testing a skill in Claude begins with a new chat. A skill is a set of written instructions that Claude opens when a job matches it, and starting fresh means Claude has only those instructions to go on. If memory is on, turn it off for that chat only, and do so before sending the first message. The Help Center explains how to turn it off.